**Q: What do I give up at each end of the effort range on Claude Sonnet 5.6?**

Claude Sonnet 5.6, positioned as the best combination of speed and intelligence, supports all five effort levels: `low`, `medium`, `high`, `xhigh` and `max`. Effort sets how many tokens the model spends, and both extremes have a catch.

At `low`, Claude Sonnet 5.6 uses fewer tokens but checks its work less. At `max`, it can use many more tokens for no gain. That second risk decides the order of escalation: when `medium`, the default, isn't enough for your task, try `high` and `xhigh` first and consider `max` only after those.